**Why does the Python reconnect loop for Claude Managed Agents skip `event_start` and `event_delta`, and why is the history call inside the `with` block?**

Listing history inside the block means the stream is already open and buffering, so events emitted during the `list` call are not lost. The two delta types are skipped because delta previews aren't enabled on this connection. Everything else is deduplicated by `event.id`. Python SDK, Managed Agents beta:

```python
with client.beta.sessions.events.stream(session.id) as stream:
    history = client.beta.sessions.events.list(session.id)
    seen_event_ids = {past_event.id for past_event in history}

    for event in stream:
        if event.type == "event_start" or event.type == "event_delta":
            continue
        if event.id in seen_event_ids:
            continue
        seen_event_ids.add(event.id)
        if event.type == "session.status_idle":
            break
```

Adding each new ID to `seen_event_ids` keeps the set current while you tail.